**Predicting which policy changes will prompt the team**

Before a rollout, a platform engineer at a game studio wants to warn colleagues about any prompt they might get. Her plan adds a status line script, one hook and a proxy address for everyone.

All three fall into categories that need approval in Claude Code server-managed settings (central configuration for Claude for Teams and Claude for Enterprise). In sessions where Claude Code asks for approval, such as those fetching with an API key or a Claude apps gateway sign-in, the user must accept:

- Shell command settings, which execute shell commands: `apiKeyHelper`, `statusLine` and `otelHeadersHelper` are examples.
- Hook configurations, meaning any hook definition.
- Certain custom `env` variables, such as proxy and base-URL variables.

Sandbox settings add further cases. Her warning should mention that Claude Code exits if a user rejects these settings.